When Claude uses tools on Claude Platform, some of them keep data at rest, and an organization's own key can protect it. That holds for browser use, computer use, text editor, bash, code execution, web fetch, web search, context management (beta), advisor tool (beta), MCP connector (beta), and structured outputs, which such organizations can use only with models other than Claude Mythos and Claude Fable. The configuration of tools and MCP is under the same key. Customer-managed encryption keys (CMEK) provide this coverage.